An IT technician at a university lab edited a settings file on each workstation to block a plugin repository that kept breaking people's setups. The block held in the terminal, yet a researcher added the same repository in claude.ai without any refusal.

Where the keys are set decides what they cover. `strictKnownMarketplaces` (the allowlist) and `blockedMarketplaces` (the blocklist) in a settings file on a computer apply to Claude Code on that computer only, and claude.ai is unaffected. To have claude.ai check repositories added as plugin marketplaces, an Owner of the Team or Enterprise organization adds the keys under **Managed settings** at **Organization settings > Claude Code**. Claude Code applies those lists as well. The marketplace the researcher already added stays in place, because marketplaces added before the lists were set or changed aren't checked in claude.ai.